A runbook for a blood donation scheduling app ends with "wait for Anthropic's confirmation message and file it." The developer who wrote it also attached the team's own Google Cloud KMS key to one workspace last month.

That final step may never complete. On Claude Models on Google Cloud (Anthropic managed), Anthropic's Business Associate Agreement (BAA) is accepted in the Claude Console, and Anthropic then emails a record of the acceptance to the address entered during account setup. There is an exception: if any workspace has a customer-managed encryption key, Anthropic might not send that email. A single workspace with such a key is enough.

The runbook should say to download the BAA from the **HIPAA compliance** card after accepting. It should also warn that HIPAA readiness covers the whole organization and can't be disabled once it is enabled.